Plus AI MCP, a plugin for creating and editing PowerPoint presentations from Claude, carries a tagline on its Claude marketplace page that reads "Highest-rated MCP for professional presentation makers." That ranking is the listing's own claim about the plugin. The same page describes Plus AI as an AI agent and set of tools for that audience.